**Q: I'm new to OAuth and poking around the Zoom plugin for Claude. Does it explain what that `state` value in the login URL is for?**

Yes. The Zoom plugin is a partner-built Claude plugin for planning, building and debugging Zoom integrations, kept in the GitHub repository anthropics/knowledge-work-plugins. It includes an OAuth concept page at `skills/oauth/concepts/state-parameter.md`, titled "State Parameter (CSRF Protection)". The page teaches that the `state` parameter prevents Cross-Site Request Forgery (CSRF) attacks in OAuth flows. In practice, `state` is a random value that your app creates before sending the user to Zoom and checks again when Zoom redirects back. The page covers an attack scenario, the defense, a JavaScript implementation and common mistakes.